For a monthly report, an analyst at a real-estate listings assistant counts the follow-up messages from Anthropic by counting files in a storage folder. She also hashes each file daily to spot edits.

The count may be low, and the hashing will find no edits from Anthropic. These messages are Safety Notices in Enterprise Frontier Safeguards (beta): requests to respond, warnings or questions. Anthropic writes only some of them to the Case bucket as files. On Amazon S3, a file sits at `review-notices/<id>.json`, and Google Cloud Storage puts that prefix inside a folder named after the organization ID. The `id` starts with `rvn_`:

```text
review-notices/rvn_01Jt5Yw2MnQx8VbK4zRcHd6F.json
```

A complete count needs the Safety Cases API, which lists every Safety Notice. Once Anthropic has written a Safety Notice file, it never changes that file.